**Q: Contract review agent in the Agent SDK workshop: which tools, which sub-agents?**

Look at the Deal desk idea in Anthropic's Agent SDK workshop (anthropics/agent-sdk-workshop). This agent reviews contract terms against standard policy and flags deviations from that policy.

Its tools come from two of the workshop's tool categories, `knowledge` and `support`. Its sub-agents are `verifier` and `classifier`. Deal desk is listed among the ten ideas that work with the existing tool library, so no new tool is required. The Vendor review idea uses the same pair of sub-agents, but it has only the `knowledge` category and evaluates vendor proposals against internal criteria.